**The "Comment" button in Claude Slides and Claude Design**

"Comment" is an icon button in the header of the artifact panel, the panel that opens beside a Claude conversation. It is where keyboard commenting on a deck or a design begins. From inside the artifact, press Escape until focus (the target of your next key press) reaches the panel, then press Tab until you land on the button. With open comments, its label includes the count, such as "3 open comments." Both templates are on Free, Pro, Max, Ultra, Team, and Enterprise plans, with Enterprise on by default from October 15, 2026.